Letting the model judge for itself how much reasoning a task deserves is how Claude Fable 5.2 (`claude-fable-5-2`) always operates on Claude Platform. No setting turns this behavior off, and no alternative mode can be selected in its place. A team that wants shallower or deeper thinking steers it by choosing a level for the effort parameter. The name of this permanently enabled mode is adaptive thinking.